A product manager proposes that underperforming AI assistants should repair their own instructions, and he wants to slot the work in as a quick addition. How large is the job really? League CEO Dan Galperin described the version his healthcare software company built with Claude, which reads agent performance scores and rewrites the prompt of an agent that scores badly. In Anthropic's customer Q&A with League he said, "That is not a feature. It is a small machine-learning system." He gave three reasons. The system has to turn a critique of a bad answer into an actual edit. It has to be stopped from writing a prompt that aces the test cases but fails on real work. And at League it spans four codebases in two languages.